The new prompt for a café's Claude shift-scheduling helper looks slightly better, up 0.04 on average, yet its cell in the hillclimb eval report stays neutral with no heat tint. The owner's developer wonders if the renderer missed the gain.

The answer is in the `PairedDelta`, the case-by-case comparison with the baseline stored under the variant's `paired` field in `state.json` (hillclimb state schema v2):

```json
{ "mean": 0.04, "ci_lo": -0.03, "ci_hi": 0.11, "n": 60, "significant": false }
```

`ci_lo` and `ci_hi` bound a Wald confidence interval computed over the per-case deltas. The boolean `significant` is true when that interval excludes zero. This interval runs from negative to positive, so the value is false. The renderer uses `significant` to gate cell tinting, which leaves within-noise results neutral.